Within the release notes of the Claude Platform documentation, the system prompts pages are where Anthropic publishes the system prompt that Claude Haiku 4.5 uses. The published text is the one that applies on claude.ai and in the Claude apps. The Claude Haiku 4.5 entry has its own anchor on the overview page, so it can be opened directly at https://platform.claude.com/docs/en/release-notes/system-prompts/overview#claude-haiku-4-5.